Up to $45,000 in discounts and credits from partners became available to Claude Startups members under the benefits expansion that Anthropic announced on October 6, 2026. These offers come from partners and are listed apart from the one-time $1,000 credit for the first-party Claude API. The partners that provide them are those in the Claude Startup Stack, which was new at the time of the announcement.